Protecting human subjects and preserving data integrity are the reasons independent oversight should be considered for every study. Four forms of oversight are offered, alone or combined: an Independent Safety Monitor (ISM), a Safety Assessment Committee, a Data Safety Monitoring Board (DSMB) and a Safety Monitoring Committee (SMC). The options, along with the rule that each trial use appropriate safety oversight, are given in Section 10.1.6 of FDA-Clinical-Protocol-Template.md, part of the clinical-trial-protocol skill in Anthropic's anthropics/healthcare repository.